A literature-review tool at a university library lets a lead agent ask for as many parallel workers as it likes. The developer wants a ceiling, and his first attempt silently dropped extra assignments, so the lead had no way to know some work never started.

The `create_subagents` handler in the Claude Cookbook notebook "Multi-agent teams under latency pressure and budgets" (Python, Messages API, September 18, 2026) enforces a cap and reports it. At most `MAX_HELPERS` helpers run at once, and only unfinished ones count:

```python
free = MAX_HELPERS - sum(not t.done() for t in helpers.values())
for brief in briefs[: max(free, 0)]:
    ...
held = len(briefs) - len(spawned)
note = f" ({held} not spawned: at most {MAX_HELPERS} helpers at once)" if held else ""
return f"spawned: {spawned}{note}"
```

Briefs beyond the free slots are not spawned. The tool result lists the spawned helpers, then tells the lead how many were held back. A finished helper frees its slot.